**Using Claude from Panama, Guatemala and nearby countries**

A student in Guatemala or a shop owner in Panama who asks whether Anthropic's assistant is open to them gets a yes. The answer is the same for people in Honduras, El Salvador, Costa Rica and Belize. These Central American countries all appear in "Where can I access Claude?", the Claude Help Center article listing where Claude can be accessed.